**With a self-hosted Agent Proxy in front of my Claude Code runners, can I skip egress restrictions on the runners?**

No. The self-hosted Agent Proxy (public beta, needs Claude Tag) is a proxy in your network that adds saved credentials to sessions' requests. When you point a runner in a Claude Code self-hosted environment at it, the runner registers and polls through the proxy by default, and Claude Code on that runner sends each session's requests there, including requests to `api.anthropic.com`. That routing doesn't block other paths. You still have to apply the runner egress rule to each runner, because only that rule stops a session from reaching other hosts directly. Self-hosted environments are in public beta on Team and Enterprise plans.